**Code review: beta headers for computer use on older Claude models**

A pull request adds a Python lookup table that picks the beta header for the computer use tool, which gives Claude screenshot, mouse and keyboard control of a desktop. Beta headers open access to features before they join the standard API. The application calls the Messages API on the Claude API.

```python
COMPUTER_USE_BETA = {
    "claude-opus-4-7": "computer-use-2025-11-24",
    "claude-opus-4-6": "computer-use-2025-11-24",
    "claude-sonnet-4-6": "computer-use-2025-11-24",
    "claude-opus-4-5-20251101": "computer-use-2025-11-24",
    "claude-haiku-4-5-20251001": "computer-use-2025-11-24",
}
```

**Comment 1: the keys are right.** On the Claude API, computer use has beta status for exactly these five models: Claude Opus 4.7, Opus 4.6, Opus 4.5, Sonnet 4.6 and Haiku 4.5. That beta group is identical on Amazon Bedrock (bedrock-runtime), Claude Platform on AWS, Microsoft Foundry hosted on Anthropic, and Google Cloud in both its Anthropic managed and Google managed forms.

**Comment 2: the first four values are right.** Claude Opus 4.7, Opus 4.6, Sonnet 4.6 and Opus 4.5 need `computer-use-2025-11-24`.

**Comment 3: the last value is wrong.** Claude Haiku 4.5 takes an older header, `computer-use-2025-01-24`. The two strings differ by one digit in the month, which makes the slip easy to miss. The corrected entry is:

```python
    "claude-haiku-4-5-20251001": "computer-use-2025-01-24",
```

**Comment 4: change the tool version too.** The header `computer-use-2025-11-24` goes with the `computer_20251124` tool version, and `computer-use-2025-01-24` goes with `computer_20250124`. In the Python SDK, pass the chosen header through `betas` and use the beta namespace.